The practice profile of the IP Counsel Plugin (`ip-legal`), part of Anthropic's claude-for-legal repository, is a plain-English document about the user's IP practice. It is stored here:

```
~/.claude/plugins/config/claude-for-legal/ip-legal/CLAUDE.md
```

This profile isn't static. It improves as the plugin is used, because the plugin's skills tell the user whenever an output relied on a default that ought to be tuned. Each such notice points at a setting in the profile that the user can adjust so it reflects how the practice actually works.